The stakeholder-update skill in Anthropic's product-management plugin gives tips for facilitating a retrospective, the meeting where a team reflects on what to change. Discussion should focus on systems and processes, not individuals. Action items are limited to 1-3, and the skill's reason is "More than that and nothing changes." Previous retro action items need follow-up, because people stop engaging if it never happens. Varying the format occasionally prevents staleness.